The developer of a town-council minutes summarizer has written a text-comparison check. It guards against the chance that a failed pickup of an unfinished `claude-sonnet-5-5` turn quietly produces the summary from the top again.

The check guards against something that the Claude API doesn't do. With Resumable Messages (beta, header `resumption-2026-10-08`), a turn that can't be resumed yields an error, and the API doesn't start the turn over. Starting again remains the app's decision.

Error handling is the better place for that effort. The 400 `invalid_request_error` responses name their cause in `error.details.error_code`. The codes are `resumption_request_changed`, `resumption_token_invalid`, `resumption_token_unusable` and `resumption_token_required`. The summarizer should read that field and branch on its value, since the fix differs from one code to the next.